**Command set of the Claude API memory tool**

The memory tool, a client-side Claude API tool for keeping files between sessions, supports six commands:

- `view`
- `create`
- `str_replace`
- `insert`
- `delete`
- `rename`

Together they let Claude create, read, update and delete the files in its `/memories` directory. Since the tool is client-side, the developer's own implementation controls the storage that these commands act on.